A reader scanning the Zoom IQ scopes in Zoom's classic OAuth list will often see the same API name twice beneath one scope. List deals shows up two times under `iq_deal:read`, and List conversations, Upload IQ file and Get a user's playlist are doubled under their own scopes. In `classic-scopes.md`, the Zoom plugin's reference in anthropics/knowledge-work-plugins, one entry of each pair is the current version and the other is the version marked [Deprecated].